**Trying three follow-up questions from one starting point**

An evaluation script takes one Claude Haiku 5.5 conversation, thinking blocks included, and sends three separate requests that each append a different final question. The existing thinking remains valid in all three. The system prompt, tool definitions, and earlier messages are identical in every branch, and nothing about which session or user sends them is examined. This content-only comparison is the prefix check, which models with preserved thinking run on resent thinking blocks. A branch that edits an earlier message would fail it.